`resolved_by`, a field on each entry from the Claude API's List Connector Request Requesters endpoint, names who decided a member's request for a directory connector. It holds either an organization member, given by identity only (user ID, name and email address), or the Admin API key that acted, identified by its ID. The field is null in the same cases as `resolved_by` on a Connector Request. The endpoint is part of the beta Connectors API, restricted to Claude Enterprise organizations without HIPAA readiness enabled.